**Q: I take it `get_admet` in Claude's ChEMBL connector returns lab-measured results for a compound. Correct?**

Not quite: the values are calculated. The ChEMBL connector's `get_admet` tool provides calculated molecular properties used to assess drug-likeness. They include lipophilicity (ALogP), polar surface area, hydrogen bond donors and acceptors, Rule of Five violations, and QED drug-likeness scores. It fits a question to Claude like "What are the ADMET properties for aspirin? Does it pass Lipinski's Rule of Five?" For quantitative activity measurements from assays, such as IC50 or Ki values for a compound against a target, the connector has a separate tool, `get_bioactivity`.